# Code review: prompt cache variables in a Claude Code launch script

The author wanted a one-hour prompt cache TTL (time to live, how long a cached prefix lasts while idle) for every request and submitted this script:

```bash
export FORCE_PROMPT_CACHING_5M=1
export ENABLE_PROMPT_CACHING_1H=1
export CLAUDE_CODE_SUBAGENT_PROMPT_CACHE_TTL=60m
claude -p "hello" --output-format json
```

**Line 1 cancels the rest.** `FORCE_PROMPT_CACHING_5M=1` ranks first among TTL controls and pins both request buckets to five minutes. Keep it only while debugging cache behavior, comparing TTLs, or overriding a longer TTL in managed settings.

**Line 3 has an invalid value.** The variable, like its setting `subagentPromptCacheTtl`, takes `5m` or `1h`, and Claude Code ignores other values. Both require v2.1.242 or later. They govern the "everything else" bucket: subagents, workflows, in-process teammates, forks, compaction, and session titles. The `-p` run on line 4 belongs to the main conversation bucket, along with interactive turns, Agent SDK turns, and inline helpers.

**Line 2 does what the author wants, with conditions.** `ENABLE_PROMPT_CACHING_1H=1` asks for the hour in both buckets but sits fifth in the order. Claude Code takes the first match among the force variable, the bucket's environment variable, the bucket's setting, a subagent's `cacheTtl` in its `experimental` frontmatter field, the enable variable, and finally the bucket default.

Suggested version:

```bash
export ENABLE_PROMPT_CACHING_1H=1
claude -p "hello" --output-format json
```

Before merging, confirm that no bucket variable, bucket setting, or subagent `cacheTtl` specifies `5m`, since each would win over the enable variable.